Tom is a contractor with two work identities. His client has him sign in to Claude Code through a Claude apps gateway, and he can never be certain which identity the sign-in picked up.

Claude Code 2.1.275 (September 17, 2026) added the signed-in account to the gateway sign-in flow. When the gateway names the account, Tom confirms it before the credential is saved, which gives him a chance to spot the wrong identity. Later he can run `/status` to see the account. Both depend on the gateway naming the account.

The same release updated signing out. For Claude apps gateway sign-ins, `/logout` also ends the session on the gateway, provided that gateway advertises token revocation. Tom can run `/logout` when he finishes the contract work, keeping that condition in mind.